"Turn off the porch light" now triggers a consultation with an expensive model. A smart-home assistant on a Haiku model began doing this after its developer added a reminder meant for harder jobs, such as designing a whole vacation routine.

The assistant uses the advisor tool (beta, Messages API, header `advisor-tool-2026-03-01`), where an executor model consults an advisor model billed at the advisor's rates. The reminder, called the nudge, raises the call rate, which can push trivial tasks into an unnecessary consult.

A mixed workload has two options. Raise `NUDGE_TURN`, the loop constant naming the assistant turn that the nudge precedes, from 2 to 3, so two-turn tasks finish before it fires. Or send it only when a task-complexity signal that the app already computes marks the request as hard.

If the system prompt contains restraint language such as "reserve the advisor for genuine uncertainty," skip the nudge entirely, because the two instructions conflict.